Restarting pods onto a mismatched certificate is what worries the on-call engineer for a city parking app. She wants the restart to run only when the certificate is good.

For a Helm-installed Claude Enterprise MCP tunnel, the commands for replacing the certificate authority (CA) chain the check and the restart with `&&`. With a CA that setup created:

```bash
kubectl -n mcp-tunnel get secret mcp-tunnel -o jsonpath='{.data.ca\.crt}' | base64 -d > ca.crt
kubectl -n mcp-tunnel get secret mcp-tunnel -o jsonpath='{.data.tls\.crt}' | base64 -d |
  openssl verify -no-CApath -no-CAstore -CAfile ca.crt &&
  kubectl -n mcp-tunnel rollout restart deployment/mcp-tunnel &&
  kubectl -n mcp-tunnel rollout status deployment/mcp-tunnel
```

The first line overwrites any `ca.crt` in the current directory. With your own CA, leave that line out and run the rest in each cluster from the directory that holds the new `ca.crt`. Unless the check prints `OK`, revoke nothing. An install with another name uses it in place of `mcp-tunnel`.